"Schema compilation", a topic in the Claude API's structured outputs schema rules, is written for models later than Claude 5.5, with one exception. The 429 error that it describes applies to all models. For Claude Mythos Preview or a model numbered 5.5 or lower, only that error carries over. Those models have their own compilation behavior, in which each schema becomes a grammar that is cached for 24 hours from last use.